**`document_text_limit_exceeded` in the Claude Messages API**

`document_text_limit_exceeded` is an HTTP 400 error code of the Claude Messages API with two possible causes. The request's PDFs may hold too much text, or its cited documents and web search results could be split into too many sentences. The fix is to send less text. Its `details`, a `DocumentTextLimitExceededErrorDetails` object, contains:

```
error_code: "document_text_limit_exceeded"
```